**Questions and answers on the Zoom Video SDK for Windows**

The answers follow the C++ API reference shipped with the Zoom plugin in `anthropics/knowledge-work-plugins`. `IZoomVideoSDK` is the SDK's main interface.

*How does an app start and stop receiving event callbacks?*
It passes an `IZoomVideoSDKDelegate*`, the callback interface, to `addListener` and later hands that pointer to `removeListener`. Neither method returns a value.

```cpp
virtual void addListener(IZoomVideoSDKDelegate* listener) = 0;
virtual void removeListener(IZoomVideoSDKDelegate* listener) = 0;
```

*Which methods lead to the core features?*
Audio, video, users, sharing, recording and chat are reached with `getAudioHelper()`, `getVideoHelper()`, `getUserHelper()`, `getShareHelper()`, `getRecordingHelper()` and `getChatHelper()`. For custom signaling, `getCmdChannel()` returns `IZoomVideoSDKCmdChannel*`.

*What options does the share struct contain?*
`ZoomVideoSDKShareOption` has a pair of `bool` fields. One is `isWithDeviceAudio` and the other is `isOptimizeForSharedVideo`.

*Where is cursor information kept?*
The struct `ZoomVideoSDKShareCursorData` holds it, including the integer fields `x` and `y`.

*How is the progress of a file transfer expressed?*
`FileTransferProgress` gives it both as sizes and as a percentage.

```cpp
struct FileTransferProgress {
    unsigned long long transferredSize;
    unsigned long long totalSize;
    float percentage;
};
```

*Can the app find the SDK version or export logs?*
Yes, three utility methods on `IZoomVideoSDK` cover this. `getSDKVersion()` and `exportLog()` each return `const zchar_t*`, and `cleanAllExportedLogs()` returns `ZoomVideoSDKErrors`.